**Reading a Smartsheet summary, cell history or version from Claude**

A sheet's summary, the history of a cell and the version of a sheet are three things that Claude can look up in Smartsheet. Each lookup has its own tool, listed here in that same order:

```
get_sheet_summary
get_cell_history
get_sheet_version
```

These tools for reading sheet information and history are part of the Smartsheet connector, which can be added to Claude from the Claude marketplace on claude.com.